**Our SaaS app exposes Claude to paying customers. The Azure subscription got verified but not linked, so I plan to tear down the setup and redo it. Good idea?**

No, on both counts. Keep the setup in Azure exactly as it is, because Anthropic's Verification Portal has already verified the access. And since your own customers use Claude through your product, don't link the subscription again. Contact your Anthropic account team instead.

This rule comes before any advice tied to the specific message. Some messages, such as "Claude usage in this subscription is already linked somewhere else", call for one more link attempt, but only when your own customers don't use Claude through your product.